**Three tool calls waiting on approval. How should I send the confirmations?**
*Self-hosted Claude Managed Agents. I also have a tool result ready to go.*

Send four requests: one for each `user.tool_confirmation` event and a separate one for the tool result. A self-hosted Claude Managed Agents server returns a `400` error when a `user.tool_confirmation` event shares a request with another confirmation, a message, or a tool result. Loop over the pending approvals and send each event alone. Sessions with async tools are the exception, as this limit doesn't apply to them. If your client handles both kinds of session, one confirmation per request works for either.